**Troubleshooting an eval hill-climb: report and state questions**

These entries apply to the `/claude-api hillclimb` workflow, which iterates on a Claude-powered app against a fixed eval and stores its state in a working directory, by default `.claude/hillclimb/<flow-name>/`.

**The report leads with the wrong metric.** Check the order of `metrics` in `_state.json`. With several metrics, the headline is the earliest one whose kind is `binary`, or `metrics[0]` if none is binary. Reorder the list to put the intended metric in that position.

**The round marked `best` has the top headline score, but the aim was lower cost.** Record the aim in `goal`, which states the metric or perf field being optimized, its direction and the metrics that must hold. `best` is then selected against it:

```json
{ "goal": {"target": "cost_usd", "direction": "lower", "hold": ["pass"]} }
```

**`best.round` is 0.** The index is 0-based, so 0 means that the baseline is the best run recorded.

**The inferred metrics or performance columns are wrong.** Set `metrics` and `perf_fields` to override the inference. Both are optional, as is everything in the file apart from `train_ids` and `test_ids`.

**It is unclear which cases moved between rounds.** Open `trajectory/scores.tsv`. The full and lite report builders both derive it, giving the per-case mean of the primary metric in one column for each round.

**The session ended in the middle of the loop.** A loop can span several sessions, and its state is on disk for this reason. The working directory preserves the progress and the history.